A Contact Center App in the Zoom client is the first of three integration modes listed by the contact-center/web skill, part of the partner-built Zoom plugin in Anthropic's knowledge-work-plugins repository. According to the skill, an app of this kind uses the engagement APIs and events of the Zoom Apps SDK. The other two modes, the external website embed and Smart Embed, are paired with different mechanisms.